A release checklist for a tenant-maintenance chatbot marks three Claude API changes as "low risk, no test needed": caching the prompt, streaming replies, and adjusting how thinking is displayed. The reasoning is that none of them touches what the model is capable of.

These three are request and display settings. Their aim is indeed to shorten the wait, or the visible part of it, without changing what the model can do, which is why they are tested first by default. They still need an eval, as every kind of latency lever does. Caching shows why: arranging static content first and variable content afterward changes the prompt itself, and on a short prompt the time saved can be too small to measure.

The checklist should require an eval run and a timing for each of the three, the same as for loop and output changes or tradeoffs.